To score the tone of old support chats, a parcel-tracking company replays archived conversations to Claude. The archives contain `tool_use` blocks, where Claude called a tool, and `tool_result` blocks, where the answer came back. Several of those lookup tools were retired long ago, so the developer maintains a file of dummy definitions just to attach to each replay.

That file became unnecessary on February 27, 2025. From that date, the Messages API no longer required a request to provide any `tools` when it included `tool_use` and `tool_result` blocks. The scoring job could send the archived messages as they were, add the grading question, and leave `tools` out of the request. The same release added a `none` option to `tool_choice`, which prevented Claude from calling any tools.